**Organization settings > Groups on Claude Enterprise**

**Organization settings > Groups** lists the user groups of a Claude Enterprise organization, and these are the groups that can be given their own availability for a plugin. A group gets there in one of two ways: it syncs from the identity provider through SCIM, or someone adds it with **Add group**. If the organization has no groups, the picker shows **No groups in this organization.**